Clients fear the disruption of switching advisors, which is why a proposal to someone leaving another advisor should contain a transition plan. That reasoning comes from Anthropic's investment-proposal skill in the GitHub repository anthropics/financial-services. The plan sits on the proposal's final page, alongside how accounts are opened, the timeline for transferring assets, expectations for the first 90 days, and the documents and next steps required. The skill titles that page "Getting Started".